**Rowan: Rocket Money's Assistant by Text Message**

Rocket Money is a personal finance app that tracks spending, cancels subscriptions, negotiates bills, and automates savings. When Anthropic interviewed two of its vice presidents for a customer Q&A, the company's newest product was Rowan, a financial assistant that runs on Claude models and sits on top of the existing app. Users reach Rowan by text message, and an in-app version was described as coming soon.

The interaction is conversational. A user writes in plain language, asking how much they spent on something, whether Rowan can negotiate a bill, or whether it can cancel a subscription, and Rowan then goes and does the work. Aaron Dignan, VP of Product & AI, said the company was also about to roll out free-trial tracking. With that feature, Rowan reads the user's Gmail, notices that a trial has started, and sends a text the day before it renews so the user can decide whether to keep it.

Dignan explained the bet behind the product with a general observation: over time, technology brings to everyone what used to be exclusive to the 1%. The most successful people have a finance expert looking after things and advising them, and Rowan is meant to put that in everyone's pocket. He identified the audience as the large number of people who want to manage their money well but lack the time, aptitude, or interest to sit in an app.

Chase Adams, VP of AI Engineering, stated the matching design goal: "I don't want to make anyone open a dashboard or read a graph." In his description, Rowan should notice a forgotten subscription or flag a charge that looks off and just tell the user, who gets the value without having to think about it.